The full conversation history should keep going out with each Messages API request when a conversation changes models to Claude Opus 5.6, from any starting model. Apps that use compaction should also leave room for long summaries, again regardless of origin. Two further rules apply from Claude Opus 5.5, 5, 4.8, 4.7, 4.6, 4.5, 4.1, Claude Sonnet 5.5, and Claude Sonnet 5: keep earlier turns unchanged, and send every thinking block back. Claude Sonnet 5.6 is the one listed starting model without those two steps.